**Troubleshooting: Claude Code refuses to open a background session**

Agent view (`claude agents`, in research preview) and `claude attach` sometimes decline to open a stopped background session. Match the message to its cause.

**`Can't open — this session is running in`**
Another process on this machine has the session's saved conversation open, such as a `claude -p` run or a terminal where you resumed it. Keep working where the conversation is running. Otherwise exit that process or let it finish, then open the session again.

**`This conversation is already open in another running Claude session`**
The holder here is another background session. Use that one, or stop it and reopen the session you wanted.

With either message, a reply you typed with the refused attempt is saved and sent the next time the session starts. Replies prefixed with `!` or `/` are the exception and aren't saved.

**`This session has no saved transcript`**
This concerns a session that you backgrounded from another conversation and that stopped before running a turn of its own. Opening it normally resumes that conversation. When the conversation can't be found, `claude attach` prints this message, and agent view shows a `restart this session fresh` hint below the session list. Press `Enter` on the same row again to restart with an empty conversation, or run `claude respawn <id>` from the shell.

**A message that there is nothing to resume**
Transcript cleanup has removed the stopped session's saved conversation, so Claude Code won't open the row. Two commands remain:

```bash
claude rm <id>        # delete the row, unless Claude Code refuses
claude respawn <id>   # run the session's original prompt again
```